**Q: My understanding is that Microsoft Foundry sits in the middle, so Anthropic just sees anonymous traffic from Microsoft when I call Claude. Right?**

No, the traffic is tied to your Azure account. Every time you call Claude through Microsoft Foundry, Microsoft passes Anthropic identifiers for that account. They include three things:

- the tenant
- the subscription
- the Foundry resource that the call went to

This happens on each call, and it happens under both hosting options, Hosted on Azure and Hosted on Anthropic. If you run two Foundry resources, the identifiers on a given call name the particular resource that received it.